Files created earlier in a turn can vanish when an application continues a paused Claude Messages API response, one whose `stop_reason` is `pause_turn` because the server-tool loop hit its iteration limit. The cause is a continuation sent without the container ID, which gets a fresh container. To keep the files, check whether the paused response has a container and remember its ID, shown here in Python:

```python
if response.container:
    container_id = response.container.id
```

That ID then goes into the next request's `container` parameter.